**Every client's agent starts in the same folder**

A marketing agency runs report-writing agents for its clients in one container with the TypeScript Claude Agent SDK. Tomás, the developer, finds all clients' drafts piled into one folder and has been prefixing file names by hand.

Each Agent SDK session is a subprocess that by default inherits the application's working directory, and tenants also share the `~/.claude.json` global config. The fix is two directories per tenant. Tomás passes a per-tenant working directory as `cwd` explicitly on every `query()` call and points `CLAUDE_CONFIG_DIR` at a per-tenant config directory:

```typescript
options: {
  cwd: tenantDir,
  env: { ...process.env, CLAUDE_CONFIG_DIR: configDir },
}
```

He must construct `tenantDir` and `configDir` so that each client gets a path no other client can read. Full isolation also needs `settingSources: []` and `CLAUDE_CODE_DISABLE_AUTO_MEMORY=1`.